Sandboxes that never come up after a Kubernetes upgrade of self-hosted Claude Managed Agents from 0.16.0 or earlier have two causes worth ruling out. Clusters whose nodes hold preloaded images need `IfNotPresent` as the `image.pullPolicy` in each sandbox values file, without exception. Clusters that restrict outbound traffic must leave sandboxes no IPv6 path to the internet and no access to node-level DNS, NodeLocal DNSCache being one example. Running the startup checks reveals routes to close, and this second condition applies with `egress.mode` set to `closed` or `gateway`.